**Comparison: one audit skill and two planning skills for Brevo**

Among the skills in Brevo Skills – Automations.app, a Claude marketplace plugin, three examine or plan how a Brevo account operates. The table follows the marketplace listing's descriptions.

| Skill | Action | Subject | Elements named |
|---|---|---|---|
| `brevo-account-audit` | Audits | Brevo settings and aggregate reports | Prioritized fixes to consent, sender authentication, campaigns, automation and transactional email |
| `brevo-automation-workflows` | Plans | Brevo automations | Verified triggers, delays, splits, re-entry, exit rules, a suitable messaging channel |
| `brevo-api-and-webhook-planning` | Plans or reviews | Brevo reporting access (plans); webhook data handling (reviews) | Approved account scopes, minimal fields, synthetic fixtures |

Automation links the first two rows. The audit skill treats it as one of five areas where fixes get prioritized, while `brevo-automation-workflows` is devoted to planning automations, from a verified trigger (the event that starts a workflow) to the exit rules that end a contact's part in it.

Reporting links the first and third rows. `brevo-account-audit` examines aggregate reports, which are summary figures, along with settings. `brevo-api-and-webhook-planning` is concerned with planning access to reporting.

Only the third of these skills is described with two alternative tasks. It can plan reporting access, or it can review the handling of data from webhooks, the automatic event notifications passed between systems. Its stated working limits are account scopes that have been approved, a minimal set of fields, and synthetic fixtures, meaning artificial sample data.